**Weird one: we received `external_storage.recovered` from Anthropic but never a failure event. Is that a bug in my handler?**

Not necessarily. With organization webhooks (beta, Claude API), you can miss either customer-owned storage event, so a recovery with no `external_storage.failed` before it is possible. So is `external_storage.failed` twice in a row. Write the handler to accept both sequences.

For the same reason, these two events shouldn't be the only way you learn about bucket trouble. Add two more signals: watch for objects arriving in your bucket while you send requests, and catch up on missed events at a regular interval, such as once a day. Catching up includes confirming that your endpoint's `state` is `enabled` and listing your buckets.